A trader wants two things before the open: a quick line on each stock that had news, and a timetable of what could move prices during the day. Two sections of the morning-note template supply them. The morning-note skill is part of the earnings-reviewer plugin in Anthropic's anthropics/financial-services repository. Its Overnight/Pre-Market Developments section gives each company a one-line summary of its earnings or news plus "our take", the analyst's own view, and adds a line for any relevant sector or macro development. Key Events Today is the timetable:

```
- [Time]: [Company] earnings call
- [Time]: Economic data release (expectations vs. our view)
- [Time]: Conference or investor day
```

Every entry starts with its time, and a data release sets expectations against the analyst's view.